**Q: I assumed that changing a workspace member's role in the Claude API would be a PATCH or a PUT. Which verb and URL should I be hitting?**

It is neither PATCH nor PUT. Update Workspace Member, the beta organization endpoint of the Claude API that changes a User's role in a Workspace, uses POST. The path is `/v1/organizations/workspaces/{workspace_id}/members/{user_id}` and the host is `https://api.anthropic.com`, so the full request line looks like this:

```
POST https://api.anthropic.com/v1/organizations/workspaces/{workspace_id}/members/{user_id}
```

Replace `{workspace_id}` with the ID of the Workspace and `{user_id}` with the ID of the User whose role you are changing. The new role travels in the JSON body as `workspace_role`.